**One chat history, several Claude models**

A team that runs the same multi-turn conversation against different Claude models may wonder whether each one holds on to the same reasoning from previous turns. That should not be taken for granted, since the set that is kept is decided by the model in use. The items in question are the earlier thinking blocks, the Claude API content blocks that carry Claude's reasoning from prior responses. Their retention is a question to settle for the specific model, along with two related topics: how thinking counts against the context window and what invalidates the prompt cache.